**The ASM measurement document and measured values**

The measurement document is the Allotrope Simple Model (ASM) record for an individual measurement. The Field Classification Guide of the instrument-data-to-allotrope skill (bio-research plugin, anthropics/knowledge-work-plugins) says measurement values, such as absorbance or volume, are written directly on it rather than inside a nested document. In this example from the guide, `absorbance` sits at the top level while the sample details are nested:

```json
{
  "measurement identifier": "TEST_001",
  "sample document": {
    "sample identifier": "Sample_A",
    "location identifier": "A1",
    "well plate identifier": "96WP001"
  },
  "absorbance": {"value": 0.5, "unit": "(unitless)"}
}
```